**X-ray reads**

X-ray reads are a feature of the live pane in the code-modernization plugin for Claude Code. When Claude reads a file in the system's code under `legacy/<system>/` (followed through a symlink), what the analysis already established about that file is attached as context only the model sees. It includes the map's callers, callees and data stores, the business flows through the file, the rules in `BUSINESS_RULES.md` that cite it, any rule a reviewer disputed, and whether the file has already been transformed. If the read covered only a window of lines, the cited rules are narrowed to those lines.